**Q: What am I supposed to tidy up when my macOS app finishes a Zoom meeting, and is there anything to check before I push an update?**

The Zoom plugin's Meeting SDK macOS 5-Minute Preflight Runbook (anthropics/knowledge-work-plugins repository) handles both questions in one step, "Confirm Cleanup + Upgrade Posture". For cleanup, it says to leave the meeting and release the Meeting SDK's resources cleanly, and to remove listeners and subscriptions when a component or the app is torn down. For upgrades, it says to re-check the quarterly version enforcement windows before release updates. The word "re-check" makes this a repeated task to do ahead of release updates rather than a single check at the start of the project.